The sign-out error codes of the Claude platform's beta organization Users API number six, and they explain why Sign Out User (`POST /v1/organizations/users/{user_id}/sign_out`) cannot sign out a given member. Two are documented with HTTP status 400 and four with HTTP status 403.

```
400  cannot_sign_out_primary_owner
400  cannot_sign_out_self
403  cannot_sign_out_managed_member
403  cannot_sign_out_membership_admin
403  cannot_sign_out_owner
403  cannot_sign_out_privileged_member
```